A developer upgrading a job-board crawler to 1.x of the `anthropic` Python SDK drafts a quick rule: inside any `async def`, put `await` before every `.parse()` and turn every `.text` into `.text()`. The crawler also handles HTML elements and date parsers that have members with those names.

That rule is too broad. Only values that come from a `.with_raw_response.` call change, so each edit should be traced back to such a call through variables, return values and test fixtures. A `.parse()` or `.text` on an unrelated object stays untouched.

The enclosing function alone does not settle sync versus async either. Two signals do: the accessor hangs off `AsyncAnthropic` or another `Async*` platform client, or the `.with_raw_response...(...)` call is itself awaited. In those cases body reads such as `parse()` get `await`, and nothing gets awaited twice.